Claude Models on Google Cloud (Anthropic managed) is the Claude API, Anthropic's programming interface for its Claude models. Two facts define it. First, Anthropic itself operates the service. Second, a customer reaches it through their own Google Cloud project. Anthropic's summary of the offering reads: "It's the Claude API, run by Anthropic and reached through your Google Cloud project."